Three things sit unconnected in a script for a wedding-seating planner: an agent that knows about GitHub, an environment to run in, and the address of the code. The developer cannot see which call joins them.

Session creation does it. In Claude Managed Agents (beta), the agent that declares the GitHub MCP server comes first, and a session then names that agent, the environment and the repository to mount. In Python:

```python
session = client.beta.sessions.create(
    agent=agent.id,
    environment_id=environment.id,
    resources=[
        {
            "type": "github_repository",
            "url": "https://github.com/org/repo",
            "mount_path": "/workspace/repo",
            "authorization_token": "ghp_your_github_token",
        },
    ],
)
```

The repository is cloned to `/workspace/repo` in the session sandbox, and the token serves for cloning and pushing. If the environment is `limited`, the call fails with a 400 error when the MCP server's host is not in `allowed_hosts`, unless `allow_mcp_servers` is `true`.